Slicing a job into ever smaller assignments for cheap workers does not keep making it cheaper. In the Claude Cookbook's orchestrator-pattern work with Managed Agents, dividing identical work across a larger number of narrow briefs (the assignments the orchestrator hands to workers) pushed the total cost up. Each worker thread carries a fixed setup overhead regardless of how small its task is, so there is a best brief size rather than a rule of finer-is-cheaper. This overhead is delegation's floor cost.